A `svac_...` ID in a legacy Usage and Cost API usage report may match nothing among your own service accounts, and querying the Admin API's service account endpoints may not surface it either. That is expected if the workspace runs Claude Managed Agents (beta) sessions. Every such workspace gets one account that Anthropic sets up, kept out of both of those listings. It is the Anthropic-managed service account.